Staff at a genealogy service pick the Claude model for transcript cleanup by typing its ID into a settings box. Someone mistypes it, and every job ends with "unexpected failure". The developer wants the message to say "check the model setting" instead.

A typo in a model ID makes the Claude API answer with HTTP 404. The same status covers an unknown endpoint and a model that is not available to the organization. Each Anthropic SDK raises a dedicated class for it: `NotFoundError` in Python, TypeScript and Ruby, `NotFoundException` in Java and PHP, and `AnthropicNotFoundException` in C#.

```python
try:
    msg = client.messages.create(...)
except anthropic.NotFoundError as e:   # 404 - e.g. bad model ID
    print("Check the model setting, for example claude-opus-5-6")
```

A 404 is not retryable, so the job should stop and report the setting rather than send the request again.